**I finished my task in the end-to-end 4D exercise and I have my output. What am I supposed to reflect on now?**

You have reached Part III, the debrief, of that exercise in Claude Academy's AI Fluency for K-12 Educators course. Working in your own notes, consider how each competency played out: Delegation, Description, Discernment, and Diligence. Identify where you looped back or changed course. Next, look over the notes you took in Part II while working with AI, and ask which question you wrote the most about and which one felt hardest. Those two observations point to where your instincts are strongest and where you still have room to grow.